# Design note: where the owner steps in during /plan-payroll

`/plan-payroll` is a skill in the Claude for Small Business plugin. It instructs Claude to forecast the next 30 days of cash and draft reminders for overdue invoices. The workflow alternates between work that Claude does and two points where the owner decides.

**First stage: the forecast.** Claude reads the bank balance, open invoices, bills due and incoming settlements. It produces a 30-day cash view with payroll dates and the low point marked, which shows whether payroll is covered.

*Checkpoint one.* The owner reviews the forecast and chooses between chasing what is overdue and skipping ahead to the next payroll.

**Second stage: the reminders.** Claude reads each overdue invoice, scores the customer on how they have paid before, and ranks the list. Each draft takes its tone from that history: a customer who usually pays on time gets a friendly note, and a repeat late payer gets a firmer one.

*Checkpoint two.* The owner reads every draft, edits as needed, approves, and tells Claude which reminders to send.

**What enforces the approval.** The plugin's skills instruct Claude to obtain approval before sending, posting or paying, but that instruction is not the only control. Permission settings, together with what each tool is allowed to do, also decide when Claude has to stop and ask. Certain settings let it go ahead without asking, and one may be the default. Since reminders concern both money and customers, the owner should check both controls, set Claude to ask first, and read each action before approving it.

The same division applies across the plugin: Claude prepares and reports, and decisions on pricing, signatures and what goes to the accountant stay with the owner and their professionals.